**What goes in the tools list to turn on code execution?**

I'm working through the Claude Academy course Building with the Claude API in Python. What exactly do I pass so Claude can run code?

Pass the code execution tool's predefined schema in the request's `tools` list. It has a `type` and a `name`:

```python
chat(
    messages,
    tools=[{"type": "code_execution_20250825", "name": "code_execution"}]
)
```

Here `chat` is the course's helper function for sending messages to Claude. The `type` value is `code_execution_20250825` and the `name` is `code_execution`. You don't write any function to back the tool, because it runs on the server side, where Claude can execute Python in an isolated Docker container.